**Computing total Claude Code input tokens, prompt cache included**

A total that covers prompt cache reads and writes can be built from Claude Code's OpenTelemetry metrics, events, or spans. With metrics, sum three types of `claude_code.token.usage`: `"input"`, `"cacheRead"`, and `"cacheCreation"`. With an `api_request` event or a `claude_code.llm_request` span, sum `input_tokens`, `cache_read_tokens`, and `cache_creation_tokens`. No addition is needed on Claude Code v2.1.331 or later if you use that span, which reports the total as `gen_ai.usage.input_tokens`.